**What would a timing middleware measure with Managed Agents?**

*I'd like latency numbers for each model call my agent makes. Would Anthropic SDK middleware on my client give me that, and where is it supported?*

It would not give you those numbers. Middleware is code that runs around the requests your SDK client sends. With Managed Agents, it runs on your client's calls to the Managed Agents API, and it does not see the model calls the agent makes inside its loop. A timing middleware therefore measures only your own calls to that API.

Middleware support for Managed Agents is in beta and covers all models. The platforms for it are the Claude API, Claude Platform on AWS, and Claude Models on Google Cloud (Anthropic managed).